**No general-access option when creating a PagerDuty key**

Someone preparing a credential for Claude Tag may open PagerDuty and find that User Token keys are the only kind offered. This happens to non-admins, because generating a general-access key takes the Admin or Account Owner role in PagerDuty. There are two ways forward: have a person with one of those roles create the key, or give the PagerDuty connector a User Token key and accept that it carries that user's permissions.